`github-cli-health-check` is the one skill included in the GitHub CLI Health Check plugin in the Claude marketplace. It runs a health check on the GitHub CLI (`gh`) that covers four things: it verifies installation, verifies authentication, lists repos, and checks the API rate limit. The listing calls the skill "runtime-aware," meaning that it adapts to where it runs. On the Claude Code cloud Routine path, it uses native `gh`.